**When does skill scanning actually run? Only on upload?**

Uploads are just one trigger. When skill scanning, the check for malicious skills and plugins, is turned on in Claude Desktop on third-party (3P), a scan starts every time a user creates, uploads, or edits a skill or a plugin in the app. A scan also starts when the user has Claude save one. The new version stays unavailable to the user until the scan finishes, and the app blocks any version that fails. Plugins are covered in Claude Desktop 20.10192.0 or later.